Eight to twelve pages, 8-12 charts embedded in the document, between one and three summary tables, and a full list of sources whose links can be clicked: these are the contents of the DOCX file a user receives as the main output. Updating the XLS model may accompany it, though earnings updates treat that as optional. The specification belongs to earnings-analysis, a skill in the earnings-reviewer agent plugin of anthropics/financial-services.